Three failed attempts into connecting a Google Cloud project, the lone backend developer at a bike-rental app opened a blank email and typed "linking is broken." Before sending it, she wondered what Anthropic would need in order to act on it.

For trouble with a linked cloud account on Claude Platform, whether an AWS account, a Google Cloud project, or an Azure subscription, the request goes to the Anthropic account team or to Anthropic support. It should carry three details:

1. The name of the organization.
2. The ID of the cloud account.
3. The exact message that appeared.

The third item means the wording as shown, not a summary of it. She replaced "linking is broken" with the message copied word for word from the Verification Portal, added the company's organization name and the project's ID, and addressed the email to her account team.